**GitHub GraphQL in a Claude Code cloud session**

A Claude Code cloud session can be refused when it tries to use GitHub's GraphQL interface. The refusal is connected to the GitHub proxy and tells the user that GraphQL is not usable from the session. It arrives as HTTP status `403` together with the message `GitHub GraphQL is not available from Claude Code sessions`.